A computer use integration that ran on Claude Fable 5.1 can start failing with a 400 `invalid_request_error` once it points at Claude Fable 5.2 or Claude Mythos 5.2. The cause to check is a declared `computer_20251124` tool, which both newer models reject on all platforms apart from Amazon Bedrock. Claude Fable 5.1 allowed that older tool with the `computer-use-2025-11-24` beta header, alongside the toolset form. The fix is to migrate the integration to the toolset that the 5.2 models support, `computer_toolset_20260801`.